When a write to the portfolio analytics platform fails, the `/pre-meeting` skill of Claude for Financial Advisors tells Claude to say so and never reshape the holdings. Claude is not to drop a position, merge holdings, substitute a proxy the advisor didn't name, or adjust a weight to get past the rejection. It reports the failure in Portfolio Review with whatever the platform said about why, skips the analytics for this prep, and keeps the performance and drift data from the portfolio data system (Orion Connect, Addepar or Envestnet/Tamarac), which never had these constraints.